The approval check for `ANTHROPIC_CUSTOM_HEADERS` in Claude Code server-managed settings (Claude for Teams and Claude for Enterprise) matches words inside each header name. `X-Client-Version` therefore requires approval, because it contains `client` and `version`. Malformed lines require approval as well: one whose name isn't a valid HTTP header token, or one whose value includes a character that an HTTP header can't carry. Before v2.1.251, Claude Code applied any value of the variable without showing the approval dialog.